The prefix shows where Claude's sessions are set to run for a connected Slack workspace. A value beginning `ccpool_` identifies a self-hosted runner pool, while one beginning `env_` identifies an environment. Both kinds arrive in the same field, despite its name mentioning only environments: `settings.environment_id` on the `anthropic_beta_claude_tag_slack_workspace` data source of the Anthropic Terraform provider.

```hcl
output "runs_in" {
  # env_... or ccpool_...
  value = data.anthropic_beta_claude_tag_slack_workspace.main.settings.environment_id
}
```